**How the MCP Registry matches an npm package to its metadata**

Metadata published to the MCP Registry (in preview) is checked against the package that underlies the Model Context Protocol (MCP) server. The mechanism for this check depends on the package type. When the server ships as an npm package, the publisher satisfies it with one extra line in `package.json`:

```json
"mcpName": "io.github.my-username/weather"
```

That required property is `mcpName`.